# Questions and Answers: HPLC Data in ASM

The answers below come from the field classification guide of the instrument-data-to-allotrope skill, found in the Bio-Research plugin in `anthropics/knowledge-work-plugins`. ASM stands for Allotrope Simple Model.

**Which ASM names do HPLC fields take?**
For chromatography (HPLC), Sample ID maps to `sample_identifier` and Injection Volume to `injection_volume`. Retention Time, Peak Area and Peak Height become `retention_time`, `peak_area` and `peak_height`. Column Temp becomes `column_oven_temperature`, and Flow Rate becomes `flow_rate`. The mappings derive from the Benchling allotropy library, and the parser source code for a given instrument is the authoritative reference.

**Can the flow rate setting sit directly on the measurement?**
No. Instrument settings must be nested in the `device control aggregate document`, inside its `device control document` array. Besides `flow rate`, the guide places `device type`, `device identifier`, `detector wavelength setting`, `compartment temperature` and `sample volume setting` in device control.

**How is a value computed from other measurements recorded?**
It carries a `calculated-data-name`, a `calculated-result` with value and unit, and a `calculated-data-identifier`. It must also always include a `data-source-aggregate-document` pointing to its inputs. Inside is a `data-source-document` array whose entries give a `data-source-identifier` and a `data-source-feature`. The guide's general example of the link, attached to a calculated value named DIN, looks like this:

```json
"data-source-aggregate-document": {
    "data-source-document": [{
        "data-source-identifier": "TEST_ID_145",
        "data-source-feature": "sample"
    }]
}
```

**What does the link accomplish?**
According to the guide, it serves three purposes. In an audit, it proves that a value came from specific raw data. During debugging, it leads from an unexpected result back to its source. If an algorithm changes, it shows which inputs need to be re-analyzed during reprocessing.